One terminal command is enough to send Claude a message through an Amazon Bedrock global endpoint on `bedrock-runtime`. It needs a model ID beginning with `global.`, a token maximum, the message and an AWS region. The `ant` CLI's `messages create` subcommand takes the first three as flags:

```bash
ANTHROPIC_BEDROCK_REGION=us-west-2 ant messages create \
  --model global.anthropic.claude-opus-5-6 \
  --max-tokens 1024 \
  --message '{role: user, content: "What is a cloud region?"}'
```

The region is supplied ahead of the command, in the environment variable `ANTHROPIC_BEDROCK_REGION`.